Priya works in customer support and wants to understand how hosted AI agents are built, but she has little interest in typing out code by hand. The "Ship Your First Managed Agent" workshop fits that goal. It lives in the `ship-your-first-managed-agent` directory of Anthropic's GitHub repository anthropics/cwc-workshops, and it teaches Claude Managed Agents by having a coding agent write everything. The README names Claude Code for that job.

The workshop has four parts. For each one, Priya pastes a single prompt and then talks to the agent that was just built. The directory's `AGENTS.md` file holds the notes for the coding agent. It says the person is there to learn Claude Managed Agents and tells the coding agent to work one part at a time. The workshop is a sample that is not maintained and does not accept contributions.